**Why approvals changed after a mid-session model swap**

A research assistant app that Hana built with the Claude Agent SDK changes models halfway through a job. Until the swap, a reviewing model cleared shell commands and network requests with no human involved. Afterwards, the session began asking for approval.

Her session started in auto mode (`auto`), the permission mode in which a classifier model allows or blocks the actions it reviews. Some models are not supported in that mode. When a session in auto mode is switched to one of them through `set_model()`, `setModel()`, or `applyFlagSettings()`, the session changes to the `default` permission mode. This change requires Claude Code v2.1.299 or later.

Hana can keep auto mode by switching only among supported models. If she needs the unsupported model, she should expect `default` mode, where calls that need approval and match no allow rule reach her `canUseTool` callback, the function that handles approvals.